The Quick Start Path in the Zoom plugin's zoom-apps-sdk skill is a seven-step order for people new to Zoom Apps. It begins with preflight checks in `RUNBOOK.md` and then reading the architecture. Third is building a first app, an Express + SDK Hello World with ngrok set up for local development. Fourth is understanding running contexts, the places an app runs, such as inMeeting, inMainClient and inWebinar. The last three steps are implementing In-Client OAuth with PKCE, adding features from the 100+ SDK methods, and troubleshooting.